During a design review, an architect at a logistics company raises a worry. Her team wants to give its Claude application access to outside tools, and she assumes that adopting a protocol means committing to a single way of connecting the two programs.

The Model Context Protocol (MCP) doesn't impose that. MCP is transport agnostic, which means that the MCP client (the bridge inside the team's application server) and the MCP server (the program that provides tools) can talk to each other using different communication methods. The most common choice is standard input/output, with both running on the same machine. They can also connect over HTTP, WebSockets and various other network protocols. Her team picks the method that suits where the two pieces run, and once connected, the client and server exchange message types defined in the MCP specification.